**Choosing a limit for a Claude agent's longest tasks**

Limits on a Claude API agent can count seconds, calls or tokens, and the right unit is the one that matches the problem. Seconds (a timeout and a clock shown to the model) fit when a user is waiting. Calls (a turn cap and a last-call message) fit when loops are the risk. Tokens (`max_tokens` and a task budget) fit when replies run long.